What a user can see or change in Salesforce from Claude is bounded by the Salesforce permissions that user already has. The claude.com changelog puts it this way: "The plugin works within your existing Salesforce permissions." The plugin in question is Salesforce in Claude, available on Team and Enterprise plans, where users sign in with their own Salesforce accounts.